**I assumed that once a TinyFish website monitor is set up, my only choice is to leave it alone or cancel it. Is that so?**

No, there are more options. The TinyFish plugin for Claude lists eight tools for monitors, which are the recurring checks it runs on a web page or search topic. You start one with `create_monitor` and look at what exists with `get_monitor` and `list_monitors`. An existing monitor can be changed with `update_monitor` or run with `run_monitor`. There is also `pause_monitor`, paired with `resume_monitor`, in addition to `cancel_monitor`.